A professor has ten minutes between lectures and wants a quick overview of what every helper in a long proof attempt reported, without opening dozens of files.

The `/math-proof:siege` skill of the math-proof Claude Code plugin keeps such an overview in `DIR/index.md`, where `DIR` is the run directory. Each query, a question that the judge sub-agent wrote for a worker, gets one line:

```
{Q} | status | abstract
```

The status is "answered", "partial" or "no answer". The abstract is the first 300 characters of the worker's reply to the orchestrating session, not the contents of the answer file. Newlines are replaced by spaces so that the entry stays on a single line. If the query was re-run, no second line is added. The same line gains ` | re-run: status | abstract`, and the re-run's status is then the one in force.